A developer looking for a form to request a better position for a listing, or a badge on it, won't find one in Anthropic's directory, the catalog of plugins and connectors inside Claude. Both choices rest with Anthropic. That holds for where a listing is placed in the directory and for whether the listing carries the Verified label, neither of which takes a separate application.